**agents-md mod: subagents and nested AGENTS.md**

With Claude Code's agents-md mod, which loads `AGENTS.md` as project instructions, a subagent that is not a fork receives a subdirectory's nested `AGENTS.md` at its own first `Read` under that directory, even when its parent's loop was already given the file. The engine behaves differently with `CLAUDE.md`: it does not hand such a subagent the nested file again. A forked subagent matches the engine on both sides. The difference applies in modes `claude-md-or-agents-md` and `claude-md-and-agents-md`.